`starting_date` on the Claude API's beta Get Connector Usage endpoint (`GET /v1/organizations/analytics/connectors`) marks the inclusive start of a date range. It is a UTC date in YYYY-MM-DD format, no earlier than 2026-01-01. Sending it turns on rollup mode, in which each entity gets one row aggregated over the whole range. It cannot be combined with the single-day `date` parameter. The endpoint requires a Claude Enterprise plan and the `read:analytics` scope.

```
GET /v1/organizations/analytics/connectors?starting_date=2026-03-01
```